**A side question that never gets an answer**

Viktor, an automation engineer, drives Claude Code from a nightly job with nobody at the keyboard. His job sometimes asks a quick question on the side, and he had wrapped that step in his own 20-minute timer in case no reply came.

The side question is the `/btw` command. Claude Code 2.1.299 (October 14, 2026) changed `/btw` side questions in non-interactive sessions to return a timeout error when they are still unanswered after 11 minutes.

On 2.1.299 or later, an unanswered `/btw` in Viktor's non-interactive job ends with that error at 11 minutes, well before his 20-minute timer would fire. His script should handle the timeout error as one possible outcome of the question. The change was made for non-interactive sessions specifically, and `claude --version` shows whether his install includes it.